**Carrying context from one Claude conversation to the next**

Some work spans several conversations and depends on files uploaded earlier, results already produced and decisions still in progress. Isolated chats do not suit that kind of work, so Claude offers a persistent workspace where every conversation shares the same background. Project Knowledge and Memory keep that background available. The workspace is called a Project, and the shared context holds for conversations started within it.